**What is the CLAUDE.MD file in Anthropic's email agent demo actually for?**

In Anthropic's GitHub repository anthropics/claude-agent-sdk-demos, the file email-agent/agent/CLAUDE.MD is titled "Email Agent Subagent Selection Guide". Its job is to help the demo's agent select the appropriate subagent for an email-related task, a subagent being one of the specialized agents that the main agent can call on. Each subagent, according to the guide, is specialized for specific types of operations and follows its own distinct workflow. The file belongs to the email-agent demo, an email client powered by Claude and the Claude Code SDK that Anthropic intends for local development only and says should not be deployed to production or used at scale.